**Keeping runners away from cloud credential addresses**

A self-hosted Claude Code runner under its egress rule should not be able to connect to a cloud credential address. Six are tested out of the box on port 80: 169.254.169.254, 169.254.170.2, 169.254.170.23, fd00:ec2::254, fd00:ec2::23, and fd20:ce::254. A successful connection produces a line such as `FAIL cloud credentials at 169.254.169.254 connects`. Clouds that serve credentials elsewhere need those addresses added by you. The test is part of `egress-check.sh`, the egress check script used when setting up the self-hosted Agent Proxy, now in public beta.